Moving a back end from a signed JWT to a secret changes the body of its requests in signing in with Claude, a beta feature. Remove `client_assertion_type` and `client_assertion`, which serve the JWT method. Don't reach for HTTP Basic authentication, because it's unsupported for this purpose. The secret that you created in the Claude Console travels in the request body instead, in a field named `client_secret`.